To join or start a Zoom meeting from a Windows app built on the Meeting SDK, a developer needs the app's Client ID and Secret, a backend-generated Meeting SDK signature/JWT, and the meeting's identifiers, namely `meetingNumber` and the password. Flows in which the host starts the meeting add a credential called a ZAK when needed. The Zoom plugin in Anthropic's `knowledge-work-plugins` repository lists these under "Confirm Required Credentials" in its "Meeting SDK Windows 5-Minute Preflight Runbook".